# Setting values in Claude Code: fixed lists, Booleans and sizes

Claude Code checks the values that it receives for its settings and environment variables, and different kinds of value fail in different ways. Three kinds are worth learning separately.

**Fixed lists.** Some settings accept only a closed set of strings. The `crossSessionInbound` setting takes `"accept"`, `"hold"` or `"refuse"`, and anything else produces the configuration warning `"crossSessionInbound" must be one of "accept", "hold", "refuse"`. The `teammateMode` setting has four permitted values: `"auto"`, `"tmux"`, `"iterm2"` and `"in-process"`.

```json
{
  "crossSessionInbound": "hold",
  "teammateMode": "in-process"
}
```

**Booleans.** The list values above are quoted strings, whereas `disableAllHooks` must be an unquoted Boolean. If the app that starts Claude Code sends it in another form, Claude Code reports `sent a non-Boolean disableAllHooks` or `Not a Boolean, but it can still turn off hooks and block command-sourced plugins`. The repair belongs to the developer of that app.

```json
{ "disableAllHooks": false }
```

Writing `"false"` with quotes is the mistake to avoid.

**Sizes.** The environment variable `CLAUDE_CODE_AUTO_COMPACT_WINDOW` is read as a number of tokens, and its floor is 100k. A value below the floor is raised to it, with the warning `CLAUDE_CODE_AUTO_COMPACT_WINDOW="<value>" reads as <N> tokens, so Claude Code treats it as the 100k minimum`. A value that cannot be used as a size is discarded, and the warning reads `CLAUDE_CODE_AUTO_COMPACT_WINDOW="<value>" isn't a usable size, so Claude Code ignores it`. A too-small number therefore still has an effect, while an unusable one has none.